**On-call runbook: no Security posture data for an organization**

Use this runbook when a Compliance API collector returns nothing about Security posture, the claude.ai page that rates an organization's Claude settings against Anthropic's recommended controls. The data has two sources: attestation activities in the Activity Feed, and current results from the results endpoint. An attestation is a person's recorded statement about a control.

**Step 1. Identify the plan and organization type.** A Claude Console organization, or one on any plan besides Claude Enterprise, has no Security posture activities in the feed, and the endpoint answers 404. Both symptoms are expected. Close the incident.

**Step 2. Confirm all three availability conditions.** The organization is on Claude Enterprise, Security posture is available to it, and its parent organization has the Compliance API enabled. When these hold, the feed records attestation activities and the endpoint returns results.

**Step 3. Compare the Compliance Access Key's scopes with what the collector reads.**

- Feed activities: `read:compliance_activities`.
- Results: `read:compliance_org_data`.
- The `attested_by` field in results: `read:compliance_org_data` together with `read:compliance_user_data`.
- `read:org_audit` satisfies all three lines by itself.

**Step 4. Ask whether the page was turned off.** While the Security posture page is off for the organization, the endpoint gives 404. Switching to the parent organization's key does not help, because that key receives the same 404. Results come back once the page is turned on.

**Step 5. Record the residual case.** Some organizations get 404 from the endpoint although the three conditions are met and nobody turned the page off. Mark the organization's current results as unavailable instead of marking its controls as failed.